# Worked example: one Claude Code session with `customHeadersHelper`

A developer on Claude Code v2.1.341 or later puts `customHeadersHelper` in user settings, `~/.claude/settings.json`. The key names a command that prints extra HTTP headers as JSON, here an `X-Workspace-Token` header for the team's gateway.

**First model request.** Claude Code runs the command, caches the headers, and adds them to the request. Had this first run failed, requests would have gone out without the headers and `/status` would show the error.

**A WebFetch call and an MCP call.** Neither carries the header, and the same holds for plugin marketplace and telemetry requests. Model requests all get it, even those bound for somewhere other than the gateway, and they don't follow redirects. Claude apps gateway requests such as sign-in would carry it only if the key were in a managed settings file or MDM policy.

**Six minutes in.** The headers are older than the five-minute default, which `CLAUDE_CODE_CUSTOM_HEADERS_HELPER_TTL_MS` can change, so the command reruns. It fails this time. Because the timer triggered this rerun, requests continue with the previous headers.

**A `403` from the gateway.** A `401` or `403` triggers another run. The command succeeds with a different token, so Claude Code resends the request once.

**The token nears expiry.** The new token is a JSON Web Token (JWT) that had several minutes left when printed, well over the 30 seconds required. When it comes within 30 seconds of expiring, the command reruns. A failure at this point, like a failure after a `401` or `403`, sends requests without the command's headers and puts the error in `/status`.